A successful lookup of a plugin marketplace by ID answers with status 200 and a JSON body. In the documented example, that body carries `id`, `name`, `type` and `created_at`, along with `owner`, `source` and `default_installation_preference`. Three more fields have sync in their names: `sync_status`, `last_sync_ended_at` and `last_sync_read_sha`. The object is a `BetaPluginMarketplace`, the return type of Get Plugin Marketplace in the Claude API's beta Plugins API, which only Claude Enterprise organizations without HIPAA readiness enabled can use.